**Plugin-Provided Skills Compared with Custom Skills in claude-automation-recommender**

In the terms of the claude-automation-recommender skill (from Anthropic's claude-code-setup plugin), a skill is packaged expertise, a workflow or a repeatable task, invoked by Claude or by the user via `/skill-name`, while a plugin is an installable collection of skills. The two sit beside three other automation types: hooks for automatic actions on tool events, subagents for specialized parallel review or analysis, and MCP servers for external integrations. Skills are created in `.claude/skills/<name>/SKILL.md`, and the recommender offers two routes to them.

**Route one: skills available through plugins.**

| Signal | Skill | Plugin |
|---|---|---|
| Building plugins | skill-development | plugin-dev |
| Git commits | commit | commit-commands |
| React/Vue/Angular | frontend-design | frontend-design |
| Automation rules | writing-rules | hookify |
| Feature planning | feature-dev | feature-dev |

**Route two: custom skills to create.** Each carries an invocation mode stating who may call it.

| Signal | Skill | Includes | Invocation |
|---|---|---|---|
| API routes | api-doc | OpenAPI template | Both |
| Database project | create-migration | validation script | User-only |
| Test suite | gen-test | example tests | User-only |
| Component library | new-component | templates | User-only |
| PR workflow | pr-check | checklist | User-only |
| Releases | release-notes | git context | User-only |
| Code style | project-conventions | none listed | Claude-only |
| Onboarding | setup-dev | prereq script | User-only |

The difference matters because the recommender is read-only and never creates or modifies files. A suggested custom skill does not exist until the user writes it or asks Claude separately to help build it.